A youth soccer league's treasurer app lets an agent pay referees by bank transfer. The amounts are small, so the developer considers letting the server decide which transfers go through.

For a tool that can move money, Claude Managed Agents (beta) calls for a person to approve each call. That covers payments, withdrawals, transfers and payouts. Set the tool's permission policy to `always_ask`, which holds the call for approval; in Python:

```python
"permission_policy": {"type": "always_ask"}
```

Do not use `always_allow`, which runs calls without approval, or `auto`, where the server evaluates calls and which is not a human checkpoint.

The league's transfer function is a custom tool, meaning the app itself runs it, and custom tools default to `always_allow`. The developer must set the policy explicitly and send no transfer until the treasurer has approved that call.